`limit` and `page` are the optional query parameters that paginate List Connector Request Blocks (`GET /v1/organizations/connector_request_blocks`), a beta Claude API endpoint for Claude Enterprise organizations. `limit` sets the page size, with a default of 20, a minimum of 1 and a maximum of 1000. `page` takes an opaque cursor copied from the `next_page` field of a previous response. That field is a string or null.